A broker has just had Claude automate his monthly statement check, and he has no evidence yet that its answers match his own. Anthropic's Small Business plugin covers this in the build-agent skill's gotchas file, which tells Claude not to skip the test run. The new skill should be run against the case the owner walked through by hand, with both results shown. An owner who hasn't seen it reproduce a known-good answer will check its output manually every time, which saves nothing, and will eventually stop running it. The file's example:

```
Ran it on June's file — the one you just did by hand.

Found the same 6 discrepancies, same amounts. It also flagged a 7th at USD 61
on the Meridian file that you skipped. Was that deliberate, or worth adding
to the rules?
```

Asking that final question is how the skill picks up a rule it was missing.